# How to fit Claude Code into your editor, tracker and repo

These three steps put Claude Code where you already work. Each one is independent of the others.

## Run it inside your editor

Claude Code comes as a VS Code extension and as a JetBrains plugin. Both embed the same agent, with the same model and the same features, so you don't need to switch over to the terminal. Open the editor's extension marketplace, search for "Claude Code", and install it.

## Connect your issue tracker

An MCP connector wires Claude into an outside tool through MCP, an open standard. One config file, `.mcp.json`, placed at the project root, connects Claude Code to GitHub, Jira, Linear or whichever tracker your team uses. Make the tracker your first connector, since it is the highest-leverage one. You can have Claude write the config:

```
set up an MCP connector for Jira in this repo
```

Substitute GitHub or Linear if that is your tracker. Once it is connected, tickets no longer need pasting, and these two messages work in a single conversation:

```
what's the top-priority issue assigned to me?
go ahead and fix it
```

## Save a prompt as a command

A skill is a reusable prompt stored in a `SKILL.md` file under `.claude/skills/<name>/`. Typing `/name` runs it as a slash command, so a skill kept in a folder called `standup` runs as `/standup`.

With the tracker and that skill in place, the project contains:

```
.mcp.json
.claude/skills/standup/SKILL.md
```